**One setup in which `url` sources load**

The `url` source type lets a user message point to an image or document by its address. With self-hosted Claude Managed Agents, the content loads under one condition: your server calls the Claude API and no model gateway is involved. In every other inference setup, all that reaches the model is the URL itself. Switch to a `base64` source to send the content, or use a `text` source when the item is a document.